A Python contractor is asked to repair the short script that shuts down a client's coding agent. It still points at the original author's account, and it falls back to the author's runtime when a setting is absent.

The script is inline in `stop-agent-on-close.yml`, a workflow of Anthropic's archived riv2025-long-horizon-coding-agent-demo. LEARNINGS.md lists four fixes. First, pass `AWS_ACCOUNT_ID` and `AWS_REGION` as `env:` vars to the Python step. Second, remove the hardcoded fallback from `os.environ.get('AGENTCORE_AGENT_ID', '<RUNTIME_ID>')`, so that the script fails loudly if the AgentCore runtime ID is missing. Third, construct the agent's ARN from environment variables:

```python
AGENT_ARN = f"arn:aws:bedrock-agentcore:{os.environ['AWS_REGION']}:{os.environ['AWS_ACCOUNT_ID']}:runtime/{os.environ['AGENTCORE_AGENT_ID']}"
```

Fourth, change `boto3.client('bedrock-agentcore', region_name='us-east-1')` to use `os.environ['AWS_REGION']`, because the original client ignores the workflow's region setting. LEARNINGS.md marks the underlying hardcoded values "[must fix]", as they break the workflow for any new deployment.